Fact research in legal and compliance matters is the work that one plugin in the Claude marketplace says it speeds up. By its listing's account, the plugin does this "by surfacing Epiq AI™ project and matter information directly in Claude." That plugin is named Epiq AI, and its page is at claude.com/marketplace/plugins/epiq-ai.